A logistics company runs shipment-rebooking agents on its own installation of Claude Managed Agents. Each Friday an engineer skims a handful of transcripts, hoping to spot an agent that did something dangerous, and knows that most sessions go unread.

Risk detection, a feature of self-hosted Claude Managed Agents, does this review. An administrator selects the agents to watch, and each check covers those agents' sessions from the last 28 days and flags the risky ones.

Before turning it on, the engineer should confirm which inference provider the server uses, meaning the service that runs the Claude models. Risk detection works with four of them:

- the Claude API
- Amazon Bedrock
- Claude Models on Google Cloud (Google managed)
- Microsoft Foundry

This company uses Amazon Bedrock, so its provider is supported.